**Editing on the Connectors card in Claude for Government**

The **Connectors** card, found under **Settings > Config** in Claude for Government, is where tenant administrators and organization owners edit an existing connector to an MCP server. One edit has a side effect. Changing the authentication method clears any stored secret, and it also clears the app details saved for **OAuth (pre-registered app)**.